**Q: Does EvenUp's AI Drafts just run all 1,000 pages of a case file through Claude's vision?**

It doesn't. AI Drafts, EvenUp's drafting product supported by Claude, reads records on a ladder and climbs only as far as each page requires. A case often arrives as 1,000 pages or more, so each page is read the most affordable way possible: real text first, then standard OCR (optical character recognition), and finally Claude's vision for scanned bills and checkbox forms that neither of the first two can handle. Vision costs the most to run. It is considered worth the price on those pages because a misread number hurts the client directly. Either the demand asks for too little, or the adjuster catches the error and the firm loses credibility.